`MCP_TOOL_TIMEOUT` sets Claude Code's overall MCP tool-execution timeout, and it also interacts with a separate per-request limit. Requests to HTTP, SSE, and claude.ai connector servers each time out after 60 seconds by default. A value above 60000 in this variable, or in the per-server `timeout`, raises that limit. A lower value shortens the overall timeout but leaves the per-request limit at 60 seconds. Stdio and WebSocket servers have no per-request timer.

```bash
export MCP_TOOL_TIMEOUT="300000"
claude
```